A team that builds on Microsoft Foundry, on Claude Platform on AWS, or on the `bedrock-runtime` endpoint of Amazon Bedrock can use the same Anthropic model as a team that works through either Google Cloud offering: Claude Models on Google Cloud (Anthropic managed) or Claude Models on Google Cloud (Google managed). It is also served on the Claude API, where nobody has to be approved for access first. The model with this reach is Claude Fable 5.2 (`claude-fable-5-2`).